An interior design tool fills a mood board with paint color, fabric and lighting as Claude chooses them. The developer animates each field separately and sees that some requests deliver all the values in a single burst, skipping the animation.

Both patterns are normal for strict tool use on the Claude API, where `strict: true` keeps a tool's inputs within its JSON Schema. When streamed, a strict tool's input may come one parameter at a time, or in full when the call ends. Requests that set a JSON output format get the whole call at the end, and so do requests governed by Inference hooks; those are two examples. Write the `claude-opus-5-6` client to render either pattern correctly. Save the board only after the stream ends with `message_stop` and the stop reason is `tool_use`.